Lars built two jobs for his university's Claude Enterprise organization: one mirrors plugin archives to a file server, and the other reads plugin data from the same API for an inventory. Each behaves well alone, but when they overlap they run into throttling. He tried giving each job its own key, and nothing changed.

Separate keys don't help, because the limit in Anthropic's Plugins API belongs to the organization. The Download Plugin Version Archive endpoint allows 300 requests per minute for the organization the key was created in, or for the parent organization when the key has no organization of its own. All Plugins API `GET` and validation requests draw from that same allowance.

Lars needs to keep the combined traffic of both jobs within 300 requests per minute, for instance by pacing them or scheduling them at different times.